Chess clubs pay for their members' game commentary in a coaching app, while the company funds its own internal test prompts. One afternoon, both kinds of call briefly fail with the same 503, and the developer begins drafting refund notes for the clubs.

No refunds are needed. In linked billing, the Claude Platform beta that lets a customer's Claude organization pay for your app's requests, 503 `overloaded_error` means the Claude API couldn't confirm whether it can bill the customer. It therefore didn't serve the request and didn't bill it.

The internal prompts failing too is consistent with this: a request that doesn't bill a customer gets the same error if the Claude API can't read your organization's billing settings. The app should retry with backoff in both cases, and if the response has a `retry-after` header, wait at least that long.